A `compaction` block is the only content in the response to an on-demand compaction request on the Claude API (beta, header `compact-2026-09-04`). Its `type` is `"compaction"`, its `content` holds the summary as text that a person can read, and its `signature` accompanies that text. The shape, with both values shortened:

```json
{
  "type": "compaction",
  "content": "Summary of the conversation: ...",
  "signature": "EuYBCkQY..."
}
```

Future requests must include the block exactly as the API returned it.